**Q: How can I tell who joined our Claude for Government organization recently, and how many people are joining?**

Use the **Users** page for who and the **Analytics** page for how many. Claude for Government release 2026.12.07.1 added each member's **Joined** date and a **Newest** sort to an organization's Users page, so sorting by Newest is the quick way to find recent arrivals. The same release added a **New members** count and a daily chart to the organization's Analytics page, which suit questions about totals and day-by-day change.